`video-statistic-data-change` and `audio-statistic-data-change` fire in the Zoom Video SDK for Web when video or audio statistics change, according to the partner-built Zoom plugin for Claude. The video event passes `type: 'VIDEO_QOS_DATA'` and a `data` object in which `encoding` is true for send and false for receive. The audio event passes `type: 'AUDIO_QOS_DATA'`. Both `data` objects have `encoding`, `bitrate`, `avg_loss`, `max_loss`, `jitter` and `rtt`; video adds `width`, `height` and `fps`, and audio adds `sample_rate`.

```typescript
client.on('video-statistic-data-change', (payload: {
  type: 'VIDEO_QOS_DATA';
  data: {
    encoding: boolean;  // true=send, false=receive
    width: number;
    height: number;
    fps: number;
    bitrate: number;
    avg_loss: number;
    max_loss: number;
    jitter: number;
    rtt: number;
  };
}) => {});

client.on('audio-statistic-data-change', (payload: {
  type: 'AUDIO_QOS_DATA';
  data: {
    encoding: boolean;
    bitrate: number;
    avg_loss: number;
    max_loss: number;
    jitter: number;
    rtt: number;
    sample_rate: number;
  };
}) => {});
```